A period of 2-5 years, counted from disclosure or termination, whichever is later, is the standard offered in place of a confidentiality duty that never ends. Trade secrets are treated separately, since they may merit protection as long as they stay trade secrets. The corresponding edit to an NDA swaps the perpetual obligation for a defined term and proposes a trade secret carveout, an exception under which qualifying information is protected longer. This position appears in `triage-nda`, the NDA pre-screening skill of the Legal plugin in Anthropic's knowledge-work-plugins repository.